**Out of curiosity, what's the lowest fixed overhead I can get on a Claude request that includes tools?**

The smallest tool use system prompt listed for the Claude API is 285 tokens, on Claude Opus 5.6 and Claude Sonnet 5.6 with `tool_choice` set to `auto` or `none`. This is the prompt that the API adds automatically to enable tool use, and the count assumes at least one tool in the request. Claude Opus 5.5 and Claude Sonnet 5.5 sit one token higher, at 286. For these four models no count is given for `tool_choice` of `any` or `tool`. Tokens from the `tools` parameter and from `tool_use` and `tool_result` blocks are added separately.